**`mint-key` and the step that follows it**

`mint-key` starts the replacement of an environment key for your own workers in self-hosted Claude Managed Agents. This `cma-server-admin` subcommand creates a new key for the environment named by `-env`:

```bash
echo "$ANTHROPIC_API_KEY" | ./cma-server-admin mint-key \
  -base-url http://127.0.0.1:8400 -env env_01595EKxaaTTGwwY3kyXdtbs -key-file -
```

It prints the key, and it writes the key's ID and expiry to standard error. The example address needs the port-forward running. Afterward, set the new key as `ANTHROPIC_ENVIRONMENT_KEY` for each process that polls, and restart that process.